**Unattended retry mode waits too long on 429s. Any way to bound it?**

Use the `CLAUDE_CODE_RETRY_WATCHDOG_MAX_WAIT_MS` environment variable, which arrived in Claude Code 2.1.295 on October 8, 2026. Unattended retry mode is the behavior controlled by `CLAUDE_CODE_RETRY_WATCHDOG`, in which Claude Code waits out 429 errors and 529 (overloaded) errors. The newer variable puts a limit on how long that waiting lasts, for both error codes. The two variables have separate jobs: `CLAUDE_CODE_RETRY_WATCHDOG` is the mode itself, and `CLAUDE_CODE_RETRY_WATCHDOG_MAX_WAIT_MS` is the ceiling on its wait. Run `claude --version` to verify that your install is new enough to have it.